HTTP 400 is all a developer at a music-lessons marketplace gets when trying to file away a memory rebuild that was started against the wrong teacher's notes. The job is still sitting in the queue.

In Claude Managed Agents, that job is a dream (research preview, Claude API), which builds a new memory store from an existing store and past sessions. Archiving works only on a dream in a terminal state, so archiving one that is `pending` or `running` returns 400. Two calls in order solve it. With the Python SDK:

```python
client.beta.dreams.cancel(dream.id)
client.beta.dreams.archive(dream.id)
```

The cancel moves the dream to `canceled` immediately. That is a terminal status, so the archive is then accepted. Be sure before making the second call, since there is no unarchive. Any partial output store remains and is cleaned up through the Memory Stores API.